An office administrator is about to let Claude work with his Evernote notes, and he has a practical question first. If an AI tool can create, edit and move things, whose account is it acting in, and does it get more access than he has himself?

The Evernote plugin's listing in the Claude marketplace answers in one sentence: "Everything happens inside your own account, under your existing permissions." The statement covers the work of the Evernote MCP server, the component that connects an Evernote account to AI tools. That work includes searching, reading and editing notes, organizing notebooks and tags, and managing tasks. By the listing's account, these actions take place in the administrator's own Evernote account, and the permissions that apply are the ones he already holds there.